**Q: If Claude Tag is enabled only in approved channels, PHI in other public Slack channels is invisible to it, correct?**

Not quite. From the channels it works in, Claude Tag can keyword-search public channels across the whole workspace, the same search any workspace member has. It can't run that search from a channel with guests or from a Slack Connect channel (one shared with another company), but it can from the others.

So a channel allowlist keeps protected health information (PHI) out of Claude Tag's reach only if your workspace policy already keeps PHI out of public channels. If you can't rely on that policy, pair Claude Tag with a separate Slack workspace that has no PHI, instead of one where PHI may appear.